**`resources/subscribe` in the MCP Inspector (legacy era)**

`resources/subscribe` is the request that the MCP Inspector, a debugging tool for Model Context Protocol servers, sends when you click **Subscribe** on a resource over a legacy-era connection. Legacy means the protocol as it stood before the 2026-07-28 revision. After the request, the resource's URI is listed in the Inspector's Subscriptions section, without any stream-status indicator. The server reports a later change to that resource with `notifications/resources/updated`, and the Inspector responds by stamping the last-updated time on the subscribed tile.